**What goes in `messages` on a continue request**

A continue request on a message thread (beta, Claude Messages API) carries only messages that the server-held conversation doesn't have yet. They usually start with a `user` message: either the next turn, or the `tool_result` blocks that answer the previous response's `tool_use`. Never send a message the thread already holds. A continue request that starts with the previous response returns an error.